**Do I have to produce a TLS certificate for `mcp-proxy` by hand, or can the tunnel stack generate one?**

The stack can generate it. In a Claude Enterprise MCP tunnel, the proxy (`mcp-proxy`) needs a server certificate issued by a certificate authority (CA) that the tunnel trusts. The stack's setup component is able to create both the CA and the server certificate, and then add that CA to the tunnel through the tunnel certificate API. That API is in beta, and the component uses a setup token from an Owner to add the CA.

With this option the CA key lives in the deployment. It's also unavailable for `kubectl apply` or Kustomize deployments, which need your own server certificate, and for several clusters that share one CA.